After testing on its eval, a game studio has three setups for generating character dialogue through the Claude API. Their timings are so close that the order flips between runs, and the developer is about to take whichever shows the lowest average today.

In a measured latency search, the staged comparison of many changes on an eval, such setups count as tied. A tie exists whenever the agreed test for a difference in seconds cannot separate configurations, each one a combination of model, effort and thinking. The tie-break is written down in advance and applied in order. Higher quality wins first. Lower cost comes next. If that still leaves more than one, the studio takes the configuration with fewer changes from the baseline, which is its current setup.